The admin panel of a small online shop should show how recently a staff member proved who they are, and the developer has been using the time of the login callback as a guess. Signing in with Claude, a Beta Service, puts the real answer in the ID token, the signed JWT returned at sign-in. Its `auth_time` claim is the time the person last authenticated to Claude.

Three more claims are useful in the same handler. `nbf` is the time before which the token isn't valid, and `jti` is a unique ID for that token. `nonce` echoes the random value that the app sent in its authorization request, and it is absent if the app sent none.

The shop validates the token, checks `nonce` if it sent one, and stores `auth_time`. An ID token from a refresh has neither `nonce` nor `auth_time`.